**I tried to activate my bucket through the Claude API's External Storage endpoint and got a 400 with `storage_verification_failed`. Is my storage half-activated now?**

No. In the Claude API's beta External Storage endpoints (`/v1/organizations/external_storage`), `storage_verification_failed` comes back with HTTP status 400 when the External Storage failed verification, and the request changed nothing. External Storage is a bucket in the organization's own cloud account, registered as `pending_configuration` and verified on activation.

To see what went wrong, read the error's details, an object of type `BetaStorageVerificationFailedErrorDetails`. Its `failed_checks` array lists what to fix, with one entry for each check that failed. Each entry has a `check` name for code to branch on, such as `versioning`, and a `message` string.